After a customer of a translation bureau complained about an interrupted job, a support engineer cleared the job's spending limit. A day later, finance asks to have a limit put back on that same job.

Claude Managed Agents (beta) does not allow it. The limit is the session's `budget`, and the engineer removed it through UpdateSession:

```http
POST /v1/sessions/{session_id}
anthropic-beta: managed-agents-2026-04-01

{"budget": null}
```

Removal is one-way. A session created without any budget is in the same position, since a budget can never be added post-create. A capped job needs a new session from CreateSession (`POST /v1/sessions`) with `budget` set from the start. Next time, support can raise the cap instead of removing it; the new value must exceed the consumed list cost, and the amount is in cents ("500" is $5).